Fatima maintains a monorepo with several instruction files for Claude Code. When a convention gets ignored, she can't tell whether its file was ever read.

The hook event `InstructionsLoaded` answers that. It fires when a CLAUDE.md or `.claude/rules/*.md` file is loaded into context, both at session start and when files are lazily loaded later in a session. A hook is a command that Claude Code runs at such an event, and this one logs the JSON it receives:

```json
{
  "hooks": {
    "InstructionsLoaded": [
      { "hooks": [{ "type": "command", "command": "jq -c . >> ~/instructions.log" }] }
    ]
  }
}
```

If Fatima also wants to know when settings are edited, she needs `ConfigChange`, which fires when a configuration file changes during a session.